Qonto MCP, the connection that brings a Qonto business account into Claude, includes these tools for clients, products, and quotes:

```
create_client
get_client
delete_client
create_product
create_quote
delete_quote
```

The Qonto listing in the Claude marketplace names all six among its tools. Three of them concern clients, one concerns products, and two concern quotes, matching the listing's statement that Claude can manage these records once connected.